When a research project stalls, one option is to stop pushing harder on the current approach and turn the problem around. Anthropic's Bio-Research plugin, published in the knowledge-work-plugins GitHub repository, teaches this kind of reframing in a reference file within its scientific-problem-selection skill. That file is `07-problem-inversion.md`, labeled Skill 7 and titled "Problem Inversion Strategies", with the nickname "Turn It On Its Head".